Before letting her team use an AI tool on withheld documents, a general counsel asks what happens to an entry that is neither clearly protected nor clearly unprotected. The privilege-log-review skill, part of the litigation-legal plugin in Anthropic's claude-for-legal repository, makes "uncertain" the default for any entry that is not confidently privileged (✅) or confidently not privileged (❌). An uncertain entry is marked ✅ + ⚠️, meaning that the privilege designation is kept and a flag goes to the attorney.

The skill tells Claude not to withhold a privilege designation on its own assessment of a subjective test, such as a document's dominant purpose. Its reasoning is that under-marking waives privilege, a "one-way door", while over-marking is corrected by the attorney in review, a "two-way door". The instruction is to prefer the recoverable error.